`github.com/anthropics/anthropic-sdk-go/v2/mcp` is the Go SDK package that makes an MCP server's tools usable as tools for the beta tool runner, which automates tool use loops on the Claude API. Fetch it before writing the code:

```
go get github.com/anthropics/anthropic-sdk-go/v2/mcp
```

Because the SDK handles the conversion, don't translate the tools' schemas or results yourself. A remote MCP server that the API can reach is a different case, served by the MCP Connector.